**Who is using the quicker mode?**

A product manager, Diego, knows some teams run Claude in a faster mode, but he can't tell how much of the organization's token usage that represents. The Claude API's beta endpoint `GET /v1/organizations/analytics/usage` distinguishes two inference modes, `fast` and `standard`. To compare them, he groups by `speed`:

```
GET /v1/organizations/analytics/usage?starting_at=2026-05-01T00:00:00Z&group_by[]=speed
```

To look at one mode alone, he uses the `speeds[]` filter. Combined with another dimension, it shows which workspaces the fast usage came from:

```
GET /v1/organizations/analytics/usage?starting_at=2026-05-01T00:00:00Z&speeds[]=fast&group_by[]=workspace_id
```

`fast` and `standard` are the only values that `speeds[]` accepts. Both requests need an Admin API key or an API key with the `read:analytics` scope, and an organization with HIPAA readiness enabled receives a 400 error from this endpoint.